Wen manages accounts for a manufacturer with 1,000 people in its Claude organization. She started a full refresh from the company directory five minutes ago, it is still running, and her manager is asking when it will be done.

The wait is normal for a manual sync under SCIM provisioning, the Claude Enterprise plan feature that keeps membership and groups in line with an identity provider through the WorkOS integration. A manual sync rescans WorkOS for the full list of members and groups in order to establish an up-to-date baseline, so its duration grows with the size of the organization. The figure to plan with is roughly one minute per 100 members. For Wen's 1,000-member organization that comes to about 10 minutes to fully resync, which means she is probably around halfway.